A help desk technician gets a ticket from a developer: the configuration that the company pushes out centrally does not seem to be reaching his Claude Code sessions, and he cannot tell why. From version 2.1.248, Claude Code has diagnostics for server-managed settings that answer this. When the settings fail to load, a warning appears at startup. In addition, both `/doctor` and `/status` carry a line that explains either the load failure or the reason the settings weren't fetched at all.

The reasons for not fetching include running on Bedrock, Vertex or a third-party provider, and having a custom `ANTHROPIC_BASE_URL`. The technician asks the developer to run `/status` or `/doctor` and read that line, which separates a failed load from settings that were never fetched.